The 400 code `ip_allowlist_too_many_ranges` tells you that a write to the Claude Admin API's IP allowlist endpoints (beta) would grow the list past its limit of 1,000 ranges. The solution is to remove or combine ranges. The limit also affects replacements: a full list has no room for old and new ranges side by side, so begin by removing ranges that nothing uses, or by merging several ranges into one broader range.